Three things stay constant however complex a sample plugin gets in the templates of Anthropic's create-cowork-plugin skill. The manifest file `plugin.json` always sits inside a `.claude-plugin` folder. Every skill gets its own directory under `skills/`, following the pattern `skills/<skill-name>/SKILL.md`, for instance `skills/fix-lint/SKILL.md`. A `README.md` sits at the top level of the plugin. This shared base appears in all three examples in `example-plugins.md`, part of the cowork-plugin-management plugin in the knowledge-work-plugins GitHub repository.